The "Claude for personal use" collection on Claude Academy is divided into two parts with five items in total. "Start here" holds three of them: Claude 101, Getting started with Claude, and Explore what Claude can do for you. "Build your AI fluency" holds the other two: AI Fluency: Framework and foundations, and AI capabilities and limitations.